**Browser usage and prompt caching in anthropic-sdk-typescript**

Using the client of Anthropic's TypeScript SDK in a browser gained support on 2024-08-21, in version 0.27.0. Caching of prompts had reached the SDK the week before as a beta feature, together with streaming helpers for the client. Both of those earlier additions belonged to the release of 2024-08-14, which is version 0.26.0.